**Plugin marketplace capacity**

A plugin marketplace in a Claude Enterprise organization holds at most 1,000 plugins. The count includes plugins that the Plugins API does not list, so it can be higher than the number visible through `GET /v1/organizations/plugins`. Anthropic can raise the limit. It is one of the upload requirements that the API applies to creating plugins and versions.